# Decision guide: stop or report back? Failures in a Rust MCP client

A Rust chatbot that connects Claude to a Model Context Protocol (MCP) server with rmcp can fail at several points. The example `MCPClient` returns some failures to its caller and hands one kind back to Claude.

**The server process will not start: stop.** `connect_to_server` spawns the server as a child process from the command and arguments given on the command line, then identifies the client as `mcp-client-rust` through a `ClientConfig`. A spawn failure returns an error beginning "Failed to spawn server process for".

**An output schema will not compile: stop.** While connecting, the client builds a `jsonschema` validator with `Validator::new` for every tool that has a `tool.output_schema`, and files it under the tool's name in `output_schemas`. A schema that cannot be compiled ends the connection attempt. A tool with no schema is skipped, which is not a failure.

**A query arrives with no session: stop.** The converted tools and the session are stored only at the end of `connect_to_server`:

```rust
self.tools = convert_tools(&rmcp_tools);
self.session = Some(session);
```

`convert_tools` reshapes the server's tools for model requests. If an earlier step failed, `self.session` stays `None`, and `process_query` answers "Client is not connected to any server". Only with a session does it build the user message, a `{"type": "text", "text": query}` block, and send the first Claude API call with the tools.

**`session.call_tool` returns an error: report back.** The query continues, and Claude receives a failed `tool_result` with `"is_error": true` and the matching `tool_use_id`. Two reasons support this choice. A rejected call is a mistake for the model to fix, and no `tool_use` block, the model's request to run a tool, may be left without its `tool_result`.